During an outage, an operations lead named Mercy Yilmaz is working with Claude in a Slack thread through Claude Tag. The thread depends on updates posted in a separate public incident channel, and she wonders whether she has to remember to tell Claude to keep an eye on it.

In the Claude Code 2.1.273 release, Claude Tag was changed so that Claude starts watching related public channels on its own. An incident channel that a conversation depends on is the example the changelog gives. Before this change, Claude watched such a channel only when someone asked it to. The change covers public channels, so Mercy's public incident channel fits, and Claude can begin watching it without her making a request.